Two engineers at a logistics startup keep arguing in pull requests about spacing and where curly braces go. Their manager, Dana, wants a short written list she can adapt and hand to both of them.

She finds one in `code-quality`, the made-up example Claude Code plugin in the plugin-dev plugin's plugin-structure skill (GitHub repository anthropics/claude-plugins-official). Its sample `code-standards` skill lists four formatting rules in `SKILL.md`. Indentation is 2 spaces for JavaScript and TypeScript and 4 spaces for Python. Lines run to a maximum of 100 characters. An opening brace stays on the same line, which the skill calls K&R style. Spaces go after commas and around operators.

These are the example plugin's own sample rules, grouped under "Style Guidelines" so that code style stays consistent. Dana can copy them into her team's skill and change any value her project handles differently.